A company serving Claude Fable 5.1 through bedrock-runtime can use that model when it offers customers Enterprise Frontier Safeguards (EFS), the beta feature that keeps safety data in a bucket the company or its customer holds. Claude Fable 5 and Claude Fable 5.2 are the only other models that Amazon Bedrock supports for this traffic, and the API is the Messages API. The main EFS setup steps are written for Claude Platform, so this company begins elsewhere, with the setup steps for Amazon Bedrock.